When a gateway in your network serves an Anthropic tunnel, its server certificate has to chain to a CA certificate attached to that tunnel. To look up such a CA certificate from a Terraform configuration, the Anthropic Terraform provider (source address `anthropics/anthropic`, currently a public beta) offers a data source that models exactly this object. Its name is `anthropic_beta_tunnel_certificate`.